**Approve, request changes, or comment only**

Three choices are put to the user at the end of one example Claude Code review command: approve the PR, request changes, or leave comments only. Before that decision point, the command has fetched the PR's details, examined each changed file for code quality, tests and documentation, confirmed passing tests, no merge conflicts and successful CI/CD, and summarized its feedback. This four-step design is the PR review example given for the sequential workflow command in `advanced-workflows.md`, within the command-development skill of Anthropic's plugin-dev plugin.